Which workspace does each of an organization's API keys belong to? A listing from the Claude Admin API answers that. On API version `2026-10-21`, `scope.workspace_id` holds the real workspace ID, and a key for all workspaces shows `scope: {"type": "organization"}`. The Python SDK reaches keys through `client.beta.organization.api_keys`, which offers `list` and `update`:

```python
for key in client.beta.organization.api_keys.list():
    print(key)
```

The REST path is `/v1/organizations/api_keys`, and the CLI equivalent is `ant beta:organization:api-keys list|update`.